When a PDF sits on your disk and you want Claude to answer questions about it through the Claude API, the file's bytes have to become text that fits in the request. With the Anthropic Python SDK and a model such as `claude-sonnet-5-5`, this takes two lines: a binary read, then a conversion to an encoded string. The encoding is base64, which is also the `type` declared in the document block's `source` object.

```python
import base64

with open(pdf_path, "rb") as f:
    pdf_data = base64.b64encode(f.read()).decode()

source = {"type": "base64", "media_type": "application/pdf", "data": pdf_data}
```